When one agent messages another inside a Claude Managed Agents session (beta, Claude API), each side has its own event type. The sender's output stream gets an event for observability at the moment of sending, typed `agent.thread_message_sent`. The target thread's input stream gets the delivery event on arrival, typed `agent.thread_message_received`. In both, the message body is an array named `content` made of text, image, document or redacted blocks. This request lists the two together:

```
GET /v1/sessions/{session_id}/events?types[]=agent.thread_message_sent&types[]=agent.thread_message_received
```